A user of the Woodstitch plugin from the Claude marketplace can set up a human listening study of text-to-speech audio and get its price without being charged. Account credit is spent by a separate tool, and the spending is capped at the quote the user approved. The no-charge tool that creates and prices the study is `create_eval`, and the one that spends credit is `start_eval`.